**Q: I can never remember the command-line syntax for joining PDFs or cutting out a run of pages. What does the `pdf` skill in Anthropic's research-agent demo give for qpdf?**

The `pdf` skill in the claude-agent-sdk-demos repository shows both jobs with qpdf's `--pages` option:

```bash
# Merge PDFs
qpdf --empty --pages file1.pdf file2.pdf -- merged.pdf

# Split pages
qpdf input.pdf --pages . 1-5 -- pages1-5.pdf
qpdf input.pdf --pages . 6-10 -- pages6-10.pdf
```

The merge command uses `--empty`, lists the input files after `--pages`, and names the output, `merged.pdf`, after `--`. The split commands name `input.pdf` first, follow `--pages` with a dot and a page range, and end with the output file. The first writes pages 1-5 and the second writes pages 6-10.